# Reference: Tools in the Tineo Plugin for Claude

Tineo, a travel-planning service, is listed as a plugin in the Claude marketplace. Connecting it lets a user review trips, flights, hotels and activities through Claude and add or update itinerary details. The listing names 24 tools, the actions that the plugin makes available to Claude. They are sorted here into three groups by name.

**Flight tools (7)**
- `flight_booking_link`
- `flight_quickadd`
- `flight_quickadd_lookup`
- `flight_route_lookup`
- `flight_status_for_segment`
- `get_flight_airport_conditions`
- `get_flight_change_history`

**Friend-management tools (6)**
- `friend_request_send`
- `friend_request_accept`
- `friend_request_decline`
- `friend_request_resend`
- `friend_requests_pending`
- `friends_list`

**Other tools (11)**
- `affiliate_program_catalog`
- `assistant_airbnb_search_trip`
- `assistant_airbnb_search_user`
- `audit_travel_documents`
- `batch_segment_create`
- `diagnose_failed_import`
- `discover`
- `fetch`
- `generate_packing_list`
- `get_day_of_travel_brief`
- `get_travel_stats`

Five of the seven flight tools start with `flight_`, and the remaining two start with `get_flight_`. Four friend tools share the prefix `friend_request_` and end in a verb: send, accept, decline and resend. Two tools in the last group have Airbnb in their names.

The plugin requires a Tineo account. Tineo states that changes update the user's Tineo itinerary, and that they do not book, cancel or change reservations with travel providers or charge the user's card.